A video producer wants Claude to learn how his studio talks, but he has no glossary to hand over, only a messy to-do app. For the `start` skill in Anthropic's productivity plugin, that is the right material. On a first run, when `CLAUDE.md` and `memory/` don't exist yet, the skill bootstraps memory from the user's actual task list. It calls that list the best source of workplace language, reasoning that "Real tasks = real shorthand."

Claude asks:

```
Where do you keep your todos or task list? This could be:
- A local file (e.g., TASKS.md, todo.txt)
- An app (e.g. Asana, Linear, Jira, Notion, Todoist)
- A notes file

I'll use your tasks to learn your workplace shorthand.
```

The producer answers by naming his app. Once Claude has access to the list, it starts analyzing the items.